The `custom-connector` skill of the Claude for Manufacturing plugin has a rule about ownership at Tier 7 of its access ladder, the scheduled export contract. Claude is told that the export request must name the owner as a role, for example "your ERP administrator", even when the actual person is unknown. The skill's reason is that a spec whose owner line is blank leaves no one to call when the folder stops getting newer.